Furniture assembly instructions are the output of one retailer's Claude API pipeline, and its cost search already has a configuration that passes. The next model tier down missed the required score at low effort and again one level higher. The developer is tempted to keep raising effort until the smaller model gets there.

The model × effort cost walk limits this chase. Once an incumbent exists, meaning a passing cell whose cost c* is the number to beat, the rightward walk to higher effort on a failing tier is capped at one or two notches. The reason is that quality is too weakly monotone in effort to pursue further. Each of those notches must also project under c* before it is run. Only the top row before the first pass has no incumbent, so its rightward walk isn't bounded by cost.